Is there any Claude model on which the SDK's automatic tool loop has left beta? There is none. The automatic loop, which runs tools on Claude's request and wraps their errors, is called the tool runner, and it carries beta status across the whole list of supported models. That list includes `claude-fable-5-2`, `claude-mythos-5-2`, `claude-sonnet-5-6` and `claude-opus-4-5-20251101`, among others. A project that lists which of its Claude Platform dependencies are still in beta should put the tool runner on that list, whichever model the project calls.